Suppose cells were processed by trypan blue exclusion with a dilution factor of 2 and diameter limits of 5 µm and 50 µm. The Bio-Research plugin's instrument-data-to-allotrope skill uses these values in its field classification guide to show how processing parameters are written in the Allotrope Simple Model (ASM). The method goes in `cell-type-processing-method`, the limits go in `minimum-cell-diameter-setting` and `maximum-cell-diameter-setting`, and the dilution is written like this:

```json
"cell-density-dilution-factor": {"value": 2, "unit": "(unitless)"}
```

All four fields sit in the guide's example `data-processing-document`.